The `-p` flag runs Claude Code in non-interactive mode, which already writes plain text. Screen reader mode, the opt-in feature that swaps the visual terminal interface for labeled, linear lines, does not change how non-interactive mode works. For people who use a screen reader such as VoiceOver or NVDA, running with `-p` remains an alternative for scripting.